**Troubleshooting: a Claude bash tool session hangs and never returns**

*Symptom.* A Python application using the Claude API bash tool (`bash_20250124`) sends a command to its long-lived bash process, and the call never comes back.

*Cause.* A pipe to a live process never reports end-of-file, so a persistent session can print a sentinel, a unique marker line, after each command and read output until that line appears. If a command never completes, for instance because it is waiting for input, the sentinel never arrives and the session is blocked forever.

*Fix.* Give every command a deadline. In this wrapper, `session` is your own object holding the bash subprocess as `process`. That process was started with `start_new_session=True` so that it has its own process group. `execute_command` reads up to the sentinel, and `restart` starts a fresh shell.

```python
import concurrent.futures
import os
import signal


def execute_with_timeout(session, command, timeout=30):
    with concurrent.futures.ThreadPoolExecutor(max_workers=1) as pool:
        future = pool.submit(session.execute_command, command)
        try:
            return future.result(timeout=timeout)
        except concurrent.futures.TimeoutError:
            os.killpg(session.process.pid, signal.SIGKILL)
            session.restart()
            return f"Error: command did not finish within {timeout} seconds"
```

The command runs on a single worker thread while the caller waits up to `timeout` seconds, 30 by default in this example. On expiry, `os.killpg` sends `SIGKILL` to the whole group, meaning the shell and every process the command started. The session is then replaced, and the returned text goes to Claude as a `tool_result` with `is_error` set to `true`.

*Finding the culprit next time.* Pass all commands through one logging wrapper that writes down the command before execution and the output afterward. With that order, a command that hangs is already on record.